"I'd like the worker to show who it is and get a temporary pass," says the sole backend developer of a plant-care reminder app running on App Engine. He has been copying a secret into the app's settings by hand and wants an outline of the alternative for calling the Claude API.

Workload Identity Federation (WIF) provides that temporary pass, and the work falls into three stages:

1. Register Google's issuer, `https://accounts.google.com`, with Anthropic. An issuer is the party that signs the identity tokens.
2. Bind the Google service account attached to the App Engine service to an Anthropic service account.
3. Have the running workload exchange its Google-signed identity token for a short-lived Claude API access token.

The Google service account must be user-managed rather than the Compute Engine default. Workloads that use Claude Models on Google Cloud (Anthropic managed) skip these stages and authenticate with Google Cloud credentials.